**Animation as code rather than generated video**

No generated footage and no AI-generated people appear in the animations Claude makes, because no video generation model is involved. Instead, the text, charts, shapes, and images a user works with are set in motion by code that Claude writes. Since the animation is code, each word, figure, and timing stays editable. Anthropic described this design on October 8, 2026, when it introduced the feature in beta as Claude Motion.